Sessions created from a bundle are Claude Code cloud sessions whose code came from an upload of your local repository by `claude --cloud`, not from a clone of the remote. Such a session can push back to a GitHub remote only when your GitHub connection, made through the Claude GitHub App or `/web-setup`, has push access to that repository.